Why would an untouched block of text stop being served from cache in the Claude API? The cause lies earlier in the prompt. When anything ahead of that block differs from the cached version, the block is invalidated along with all content that follows the difference. The change can be anywhere in the leading part of the prompt, called the prefix, and its size does not matter. Claude API prompt caching behaves this way because it is a prefix match.